**Q: I've got a stack of PDFs to combine, one with sideways pages and a few pages I don't need. Which tools in the Avanquest PDF API Extension handle that sort of file and page work?**

Combining files is `pdf_merge`, turning the sideways pages is `pdf_rotate`, and removing unwanted pages is `pdf_delete_pages`. The Avanquest PDF API Extension has three more tools for manipulating PDF files and pages: `pdf_split` divides a PDF, `pdf_compress` compresses it, and `pdf_resize` resizes it. Its Claude marketplace listing counts merging and splitting files, compression and page editing among the plugin's features. Claude Desktop reaches all six tools through the extension, which is an MCP (Model Context Protocol) server for the Avanquest PDF API.